`allowed_domains` and `blocked_domains` are per-tool web settings for web search and web fetch in Claude Managed Agents (beta). They can be revised on an existing session through `sessions.update()`, which requires the `idle` status. After the update, the new domain lists apply for the rest of that session. Because the settings are part of `agent.tools`, they are sent within a full replacement array, and the stored agent's configuration is not affected.